Datadog, Dynatrace, Elastic, Grafana Cloud, Honeycomb, New Relic, Splunk, Sentry, Amazon CloudWatch Omni, Databricks, Snowflake, Mixpanel, PostHog, Arize AI, Braintrust, Langfuse, LangSmith, Pydantic Logfire and Raindrop are the 19 partners that Anthropic names for Claude OpenTelemetry traces. A trace is the full record of one request, created by the Claude API or the Anthropic SDK. These partners accept the OpenTelemetry Protocol (OTLP), and so can other platforms, which are equally valid destinations.